Elena is choosing between Cloud Run and Amazon ECS on Fargate for her company's Claude apps gateway. Her developers' Claude Code responses sometimes stream for over a minute, and she wants them to survive deployments.

From v2.1.274, the gateway lets open requests finish within a drain window after `SIGTERM`, 25 seconds by default and set with `CLAUDE_GATEWAY_DRAIN_TIMEOUT_MS`. The platform can cap how long that drain runs:

* **Amazon ECS on Fargate**: the `stopTimeout` grace period allows at most 120 seconds.
* **Cloud Run**: an instance is stopped 10 seconds after `SIGTERM`, so open streams get at most 10 seconds, whatever the drain window is.

The grace period must be at least 5 seconds longer than the drain window. On Fargate, a window of `110000` milliseconds with a `stopTimeout` of 120 fits. Elena picks Fargate, since a longer window changes nothing on Cloud Run.